**I've always thought test cases for a prompt have to be typed out by a person. Is that the only way to get evaluation data for a Claude prompt?**

Writing by hand is one of two options. The Claude Academy course "Claude with Amazon Bedrock" names both ways to create an evaluation dataset, which is the set of input examples that get combined with your prompt and sent to Claude. You can write the test cases manually, or you can have Claude generate them automatically. The course demonstrates the automatic route: a Python function asks Claude for three AWS-related tasks that need Python, JSON, or regex solutions and parses the reply as JSON. For that generation job, a faster model like Haiku makes sense, since multiple test cases are being produced.